Ninety days after you last saved a website password for Claude to use, that password stops working and Anthropic deletes it from its database. You will still see the site and username listed, because only removing the login takes those away. This is the expiry rule for Claude's saved logins, and choosing "Always allow" over "Ask every time," or the reverse, doesn't change it. The feature is in beta, with a gradual rollout in the US on the Pro, Max, and Ultra plans.